A consulting firm runs a separate internal tool server for each project team and makes them all reachable to Claude over one shared connection. After the administrator adds the latest batch of servers, the client component's log complains about going over 100.

With MCP tunnels in Claude Enterprise, a route ties the subdomain in a connector URL to an MCP server's internal URL, and routes are subject to a limit. The tunnel client's message `exceeds limit 100` refers to that route limit. The administrator has three ways forward:

- Remove routes, for example those of finished projects.
- Move some of the routes to another tunnel.
- Ask the Anthropic account team about the route limit.

The message appears in the tunnel client's log, so that is where he looks for it.